Source disclosure, a reproducible build and, in some cases, installation information make GPL especially hard to comply with when code ships in hardware or as closed-system firmware. Teams building such products should therefore work out GPL compliance ahead of shipping and not leave it until afterward. The warning comes from the embedded / firmware row of the deployment table in `oss-review`, the open source license skill in Anthropic's ip-legal plugin (claude-for-legal repository).